**Postmortem drafting when plugins are admin-managed**

In some organizations an admin controls which plugins appear in Claude Cowork, and an on-call engineer may find that the one suggested for incident work isn't there yet. That doesn't block the postmortem: the engineer can go straight to the prompt, and Claude drafts the document anyway. The plugin that can be skipped this way is Engineering, home of the `/incident-response` skill.